A wedding florist, Priya, has just looked up her text thread with a bride and seen a question about delivery time. She would like to answer right there instead of picking up another device. Is the tool she used only for looking things up, or can it reply too?

RingCentral Phone, the plugin on the Claude marketplace for personal RingCentral communications, does more than retrieve information. Its listing says that when a user is ready to follow up, it can also help send SMS messages through RingCentral. The plugin's tool list includes an entry named `message_store_create_smsmessage`. Priya can therefore find the conversation in Claude and then have RingCentral Phone help send her reply as an SMS through RingCentral.